**Q: We have an internal billing API that takes a bearer token, and I'd like Claude Tag sessions to be able to call it. What does the request look like?**

Add a bearer credential to the Bundle that the sessions use, through the beta Claude Tag API:

```bash
curl https://api.anthropic.com/v1/organizations/claude_tag/bundles/$BUNDLE_ID/credentials \
    -H 'Content-Type: application/json' \
    -H 'anthropic-version: 2026-10-21' \
    -H 'anthropic-beta: experimental-claude-tag-2026-10-21' \
    -H "Authorization: Bearer $ANTHROPIC_API_KEY" \
    -d '{
          "allowed_hosts": ["api.example.com"],
          "auth": {
            "headers": [
              {"name": "Authorization", "value": "Bearer YOUR_TOKEN"}
            ],
            "type": "bearer"
          },
          "display_name": "Internal billing API"
        }'
```

`$BUNDLE_ID` starts with `capp_`, and `value` holds the whole header value, including the `Bearer` scheme. Claude Tag then adds the header to sessions' requests to `api.example.com`. In an Anthropic-hosted environment, this does not apply to Claude's fetch tool or to API requests and Git operations on GitHub. The token is not tried against your service, and no response returns it.